# How to add the Jira & Confluence connector to Claude Tag

These steps connect an Atlassian Cloud site to Claude Tag with an API token. They assume that a dedicated Atlassian account for Claude already exists.

**In Atlassian**

1. Sign in as the dedicated account.
2. Open id.atlassian.com/manage-profile/security/api-tokens and create an API token. Create it without scopes. Atlassian accepts tokens with scopes, service account tokens included, only at its `api.atlassian.com` gateway. It doesn't accept them at your site's hostname, so the **Jira & Confluence** entry can't use them.
3. Store the token somewhere you can retrieve it, because Atlassian displays it a single time.

**Before you save anything**

Decide how widely the connector should apply. The first credential added for a service from the **Claude's connectors** tab turns on in every workspace and channel the moment it is saved. If you want narrower reach, look into where a new connector applies before you finish the form.

**In Claude Tag**

4. Go to **Organization settings > Claude Tag > Claude's connectors** and click **Add**.
5. Select **Jira & Confluence**.
6. Keep **Paste an API key** selected and click **Continue to Jira & Confluence**.
7. In the connect form, with **Use an API token** selected, fill in the dedicated account's email address, the token from step 2, and your own site's hostname, such as `your-domain.atlassian.net`. That site is the only place Claude sends the token.
8. Click **Connect** to save the connector.

To check the result, start a new thread in a channel where the connector is on and ask Claude to fetch one issue or page by key or URL.